A museum is cataloguing its photo archive with a Claude Managed Agents (beta) agent. The developer's progress screen waits for the session to go idle between boxes of photographs, but the screen rarely changes. Once, an idle did arrive mid-job, and the app wrongly announced that cataloguing had finished.

The agent had started a dynamic workflow run, a job with many pieces that the server spreads across session threads. While a run is running, the session stays `running`, so idle events don't mark progress through it. There is one exception: the session can emit `session.status_idle` with the `stop_reason` `requires_action`, which happens when no thread is working and one thread waits on the client.

That mid-job idle was a request for input. The app should read `stop_reason`, answer whatever is waiting, such as a custom tool call or a tool confirmation, and keep listening to the event stream.